**Q: I'm pretty new to all this. What is supposed to change once I hook Claude up to the apps I already work in?**

Anthropic's answer, given when it launched its directory of Claude connectors on July 14, 2025, is that Claude gets access to the same tools, data, and context that you have. A connector is the link between Claude and one of your apps or services. In Anthropic's words, that access transforms Claude "from a helpful assistant into an informed AI collaborator." The company named two practical results of the change: Claude gives you more relevant responses, and it can work with you directly in your tools.